**There's a banner on my Claude Desktop home page since we moved to Claude Enterprise. Clicking Remove just dismisses it, right?**

No, don't click it. After a migration from a cloud provider to Claude Enterprise, the **Remove** button on the home page banner deletes your migrated chats, sessions, and projects. The deletion includes any work you added to them after the migration.

The same warning covers **Remove** in **Settings > Privacy > Import**. You'll probably visit that page to click **Add instructions**, **Add to memory**, or **Import…** while finishing the move, so take care to leave **Remove** alone there too.